**Why a retired model is missing from Claude Code's model list**

Retired models no longer appear among the choices in Claude Code unless one of them is the model currently in use, in which case that single model stays. Someone who notices that a retired model has disappeared is seeing a change that the Claude Code changelog lists under version 2.1.336 for the `/model` command.